# Field guide: Claude model families and thinking titles on Amazon Bedrock's `bedrock-runtime` endpoint

Most platforms describe their support for thinking titles with the phrase "All models." The `bedrock-runtime` endpoint of Amazon Bedrock names its models one by one. Thinking titles are the short status lines that Claude streams on the Messages API to say what it is working on while it reasons. They are in beta and require the header `thinking-display-titles-2026-12-01`.

Keep the two Bedrock entries apart. Amazon Bedrock has a beta entry that covers "All models," and Amazon Bedrock (`bedrock-runtime`) has its own beta entry with the list below. On that endpoint, Claude 4.6 and earlier models might reject the header with a 400 error.

| Family | Beta, no header caveat | Beta, might reject the header |
| --- | --- | --- |
| Fable | 5.2, 5.1, 5 | none |
| Mythos | 5.2, 5.1 | none |
| Opus | 5.6, 5.5, 5, 4.8, 4.7 | 4.6, 4.5 |
| Sonnet | 5.6, 5.5, 5 | 4.6 |
| Haiku | 5.5 | 4.5 |

**Fable and Mythos.** Three Fable versions and two Mythos versions appear, and none of the five carries the warning.

**Opus.** Seven versions are listed, the most of any family. The dividing line falls between Claude Opus 4.7, which has no caveat, and Claude Opus 4.6, which does.

**Sonnet.** Four versions are listed. Claude Sonnet 4.6 is the only one that might answer the header with a 400.

**Haiku.** Claude Haiku 5.5 and Claude Haiku 4.5 both appear, and the warning attaches to Haiku 4.5.

When a model in the right-hand column refuses the header, omit the header and choose a different `thinking.display` value.